**Q: I've been quoting the train score as the result of our hillclimb run. Is that the number the report treats as the main one?**

No, the headline is the test split. In the hillclimb eval report of the Claude API skill, `summary.test` in `state.json` is the headline result, and `report.html` displays it with confidence interval (CI) bars. `summary.val` and `summary.train` are the other two split scores. When you quote the figure, also say which metric it measures. `summary.headline_metric` holds the id of the metric over which the `test`, `val` and `train` scores were computed, and the score-by-split chart takes its title from that field.